**Claude Rust SDK: crate name, and can I let minor versions auto-update?**

The crate is `anthropic` on crates.io. Install it with:

```bash
cargo add anthropic
```

Be careful with automatic minor updates. Anthropic launched the Rust SDK for the Claude API in public beta on December 16, 2026, with a warning that minor releases can include breaking changes until version 1.0. Before 1.0, a higher minor version number is no promise that your code will keep working unchanged, so treat each minor release as an upgrade that you review and test deliberately.